**Q: What does Attention actually do? Is it another call transcription tool?**

It goes beyond transcription. Attention is a company that built a platform of AI agents to automate the administrative layer of sales, meaning the work a rep faces after every call: updating fields in the CRM (the customer relationship management system), writing follow-up emails and logging notes. For organizations running thousands of calls, Anthropic's case study on Attention describes that accumulated burden as a serious drag on revenue. The platform is meant to take action on what was said in a call, and producing a transcript is only part of that. Attention uses Claude, through the Claude Platform, as the reasoning engine of the product.